At a logistics startup that uses Claude through Google Cloud, Mateo has been asked how much the organization has spent since the start of September 2026. He works with gcloud daily and wants to query the figure with the credentials he already uses there.

On Google Cloud (Anthropic managed), the beta Get Cost By Dimension endpoint reports cost in USD for a date range. It is reached through `claude.googleapis.com`, with a gcloud application-default access token as the bearer token:

```bash
curl -G https://claude.googleapis.com/v1/projects/$ANTHROPIC_GOOGLE_CLOUD_PROJECT/locations/global/claudeOrganization/invoke/v1/organizations/analytics/cost \
    -H 'anthropic-version: 2026-10-21' \
    -H 'anthropic-beta: analytics-usage-cost-2026-08-24' \
    -H "Authorization: Bearer $(gcloud auth application-default print-access-token)" \
    -d 'starting_at=2026-09-01T00:00:00Z'
```

Mateo sets `$ANTHROPIC_GOOGLE_CLOUD_PROJECT` to his project, which forms part of the URL path along with the location `global`. As written, with no `group_by[]` and no `time_bucket_width`, the request returns a single row aggregating the range. Organizations with HIPAA readiness enabled cannot use this endpoint and receive a 400 error.